**Q: I keep hearing that moving Bun off Zig helped with memory leaks. Is there any number behind that?**

There is. Anthropic reported in July 2026 that in Bun's Rust port, which Jarred Sumner produced from the Zig codebase using Claude Code, every memory leak the team's tooling can detect had been fixed. The claim covers detectable leaks specifically. As a measure, one benchmark of 2,000 repeated builds dropped from 6,745 MB of memory to 609 MB. Manual memory management was the main gap between the two languages: in Zig, a caller that forgets to free a buffer still compiles, and the leak only surfaces at runtime.